`Error: claude native binary not installed.` is the message Claude Code prints on macOS and Linux when an npm install or update left `claude` without its native binary. On Windows, the shell reports that it can't run the file instead. The first diagnostic step is checking npm:

```bash
npm --version
```

A result starting with `12` points to the cause: npm 12 skipped Claude Code's postinstall step, the step that puts the binary in place, unless your npm config allows that step. Any other npm version means a different cause, such as disabled optional dependencies.